For medical classification and billing work, Claude can be given access to the full diagnosis and procedure code sets. Diagnoses are coded in ICD-10-CM, and procedures are coded in ICD-10-PCS. Both sets, in complete form, reach Claude through the ICD-10 Codes Connector, which appears in the Claude marketplace as a plugin under the name ICD-10 Codes.